**Q: My Agent Skill eval runs are done and I have a folder of outputs. What does "grading" them actually involve? Just ticking boxes?**

It takes a little more than a tick. Grading means taking each assertion (a verifiable statement about what the output should contain or achieve), evaluating it against the actual outputs of the run, and recording **PASS** or **FAIL** together with specific evidence.

The evidence should quote or reference the output instead of just stating an opinion. For the assertion "The chart title or caption mentions revenue", suitable evidence for a PASS is "Chart title reads 'Top 3 Months by Revenue'". For "Both axes are labeled", a FAIL might be backed by "Y-axis is labeled 'Revenue ($)' but X-axis has no label".